Halfway through a file, a translator named Sofia cannot tell whether a value may be empty or which of several types it can hold. She checks the project's lookup list, and that spot is not there. Should she guess, or stop?

The run1-toml Translation Rulebook in anthropics/code-migration-kit-with-claude-code, written for migrating toml 0.10.2 from Python to TypeScript, gives a set procedure. Nullability and union-type contracts are "looked up, not decided", and the place to look is `migration/inventory.tsv`, the gap inventory. A site missing from that file counts as an inventory bug. The translating agent then does four things: it flags the gap, applies the most conservative type, adds a `TODO(port)` marker for the deferred decision, and keeps moving. Sofia's case would end with a flagged, marked, conservatively typed line rather than a halt.